**My loop has always exited on `end_turn`. Since switching to async tools on the Claude API, some results never reach Claude. What changed?**

`end_turn` no longer means the work is over. Claude can end its turn while a call is still running, for instance to report on one call while another continues, or to answer the user. That response has a `stop_reason` of `end_turn` and no tool call, and a loop that exits there never delivers the pending result.

Keep looping until no call is running:

1. Wait until a running call has a result to send. No wait call needs answering at this point.
2. Send a `user` message with the late results, as `tool_result` blocks carrying the earlier calls' IDs.

Claude's next response can call tools or end the turn again.